Writing a ticket to IT, the developer of a brewery's tour-booking assistant wants to include exact clicks, because Google won't let her into the Claude Console for Claude Models on Google Cloud (Anthropic managed). The ticket must reach an administrator with the **Service Settings** privilege, who works in the Google Admin console:

1. Open **Security > Access and data control > API controls** and click **Manage App Access**.
2. Under **Configured apps**, click **Configure new app**.
3. Enter this client ID and click **Search**:

   ```text
   713353885684-ipfv4m15r2hpjl35kb76napu1lghk3mc.apps.googleusercontent.com
   ```

4. Click the app in the results.
5. Choose a **Scope**, which sets who is covered, and click **Continue**.
6. Choose an **Access to Google data** option and click **Continue**.
7. Review the settings and click **Finish**.

These clicks fit an app that isn't yet configured or pending review. Changes can take up to 24 hours, so she shouldn't count on same-hour access.